**End-to-end UI testing with computer use in the Claude Code CLI**

Computer use, which gives Claude control of apps on screen, can run an end-to-end UI test on a local app such as one built with Electron. A plain request is enough:

```text
test the onboarding flow
```

Claude opens the app, clicks through signup, and takes a screenshot at each step. No Playwright config and no test harness are needed. The feature requires macOS 14 or later and an interactive session, and it is available on Pro, Max, and Ultra plans, with Team and Enterprise in public beta.